**`CLAUDE_CODE_AUTOMOUNT_ROOTS` and autofs on Linux**

`CLAUDE_CODE_AUTOMOUNT_ROOTS` is the Claude Code variable to set when an autofs map root lies deeper than one folder below `/`. It accompanies a start-up improvement in version 2.1.323 for Linux machines where `/home` is an autofs map. On those machines, Claude Code no longer looks up files in `/home` itself.